# Design note: which requests does a header rewrite actually reach?

A client that moves its API key from `Authorization` back to `X-Api-Key`, for a proxy that reads the older header, has to cover the right set of requests. The Anthropic SDKs for API version `2026-10-21` raise three cases.

**Retries must be covered (Python).** The rewrite belongs in an `auth` function on the HTTP client, which runs for every request sent, retries included. It takes and returns an `httpx2.Request`:

```python
def send_x_api_key(request: httpx2.Request) -> httpx2.Request:
    if request.headers.get("Authorization") == f"Bearer {api_key}":
        del request.headers["Authorization"]
        request.headers["X-Api-Key"] = api_key
    return request
```

Pass it as `DefaultHttpxClient(auth=send_x_api_key)` for `Anthropic` or `DefaultAsyncHttpxClient(auth=send_x_api_key)` for `AsyncAnthropic`.

**Beta calls must be covered (PHP).** A key placed in the client's `extraHeaders` disappears whenever a request brings `extraHeaders` of its own, which all `$client->beta` endpoints needing a beta header do. A middleware is the right tool:

```php
$sendXApiKey = fn (RequestInterface $request, callable $next): ResponseInterface => $next(
    $request->withoutHeader('Authorization')->withHeader('X-Api-Key', $apiKey)
);

$client = new Client(apiKey: $apiKey, requestOptions: ['middleware' => [$sendXApiKey]]);
```

**Redirected requests must be skipped (Ruby).** On a redirect to a different origin, the Ruby SDK removes `Authorization` and therefore the key, even for a hop from `http` to `https` on one host. The `middleware:` lambda given to `Anthropic::Client.new` opens with a check that forwards such a request unchanged:

```ruby
send_x_api_key = lambda do |req, nxt|
  next nxt.call(req) unless req.headers["authorization"] == "Bearer #{api_key}"
  nxt.call(req.with(headers: {**req.headers.except("authorization"), "x-api-key" => api_key}))
end
```